A workflow-run threshold is a line in the lead agent's `system` prompt that says when a few subagent spawns are no longer enough. In Claude Managed Agents (beta), workflow runs belong to dynamic workflows and suit work with many pieces better than a roster does. An engineering lead that normally spawns three concurrency reviewers can be given this rule:

```
When the change touches more files than three reviewers can cover, start a workflow run that gives each file to a Concurrency reviewer instead.
```